The Claude Code debug log line `mcp_tool hooks are not available for the 'SessionStart' hook event (no MCP client context)` means that an MCP tool hook was skipped and its tool was not called. An equivalent line names `Setup`. The cause is timing: the session's MCP servers aren't yet available to hooks when these events fire. The affected events are all `Setup` events and the launch-time `SessionStart`, including launches with `--continue` or `--resume`.